**Two outcomes of `/hookify:list`, compared**

In Anthropic's hookify plugin, part of the claude-plugins-official GitHub repository, rules are markdown files that pair a regex pattern with a message to show when it matches. The `/hookify:list` command gives Claude two different reports to produce, depending on whether any rules exist.

**When rules are present**, the report is headed "Configured Hookify Rules". A table lays out the columns Name, Enabled, Event, Pattern and File, and a total line splits the count into enabled and disabled rules. The command's sample shows a `bash` rule matching `rm\s+-rf`, a `file` rule matching `console\.log\(`, and a disabled `stop` rule. Short previews follow, one per rule, each stating the event, pattern, message, status and file path. The footer is about upkeep: edit a `.local.md` file directly to modify its rule, set `enabled: false` or `enabled: true` in the frontmatter to disable or enable it, remove the file to delete it, and use `/hookify` to create another.

**When no rules are present**, the heading becomes "No Hookify Rules Configured", and there is no table. The text is about getting started instead. It suggests running `/hookify` to analyze the conversation and create rules, writing a file such as `.claude/hookify.my-rule.local.md` manually, or consulting `/hookify:help` for documentation. It finishes by sending the user to `${CLAUDE_PLUGIN_ROOT}/examples/`, where the plugin keeps example rule files.

The `/hookify` command appears in both reports as the way to create rules. The pointers to `/hookify:help` and to the examples directory appear only in the empty one.